The escalation-flagger skill in Anthropic's claude-for-legal commercial-legal plugin follows the rule "When in doubt, escalate." Its reasoning is that the two kinds of error cost different amounts. An unnecessary escalation takes about 30 seconds of the approver's time: they read it, say "fine, proceed," and the record shows they saw it. A missed escalation means signing a contract term nobody approved, which the skill calls a one-way door.